What Anthropic's Python SDK should do with a value that it doesn't recognize depends on where the value turns up. When code is deciding on a permission or a security matter, the answer is to deny. When code is accumulating data, known event types are matched and anything else is returned as it was, with `lib/sessions/_accumulate.py` as the example. CLAUDE.md in anthropics/anthropic-sdk-python names the error on the security side "Failing open on unknown values".